Keeping a new Claude Agent SDK project on current packages involves checks on both sides of the install. Beforehand, Claude should look up the latest versions through WebSearch or directly on npm or PyPI; afterward, it should confirm which version was installed and tell the user. It should also consult the official documentation for version-specific requirements, for example a needed Python or Node.js version. These are instructions from the `/new-sdk-app` command in the `agent-sdk-dev` plugin of anthropics/claude-plugins-official.